**Thinking blocks belong in `messages`**

Thinking blocks can appear in a Claude Messages API response alongside `text` and `tool_use` blocks. A loop for async tools, which sends a running result for a slow call and the outcome later, has to allow for them when it records Claude's turn. The way to do that is to add the response's complete `content` to `messages`, with no block left out. The sample Python async tool loop stores responses this way.